History in Claude Desktop on 3P, the desktop app configured with a third-party inference provider, is stored on the device. Apart from SSH remote sessions and any export or copy that was made, it exists only on that device, so deleted history can't be recovered. It doesn't follow a user to another computer, and users should talk to IT before they change devices.